A moving company keeps a catalog of its cloud resources, recording each one's name pattern and what it relies on. It holds its own Amazon S3 bucket for a Claude-powered quoting assistant, and two role entries are still empty.

Those are the transcripts and review roles of Enterprise Frontier Safeguards (EFS) on Claude Platform. The Terraform setup file defines them apart from the other five, in `aws_iam_role.transcripts_and_review`:

```hcl
depends_on = [aws_s3_bucket_policy.retention, aws_iam_role.anthropic]

name        = "anthropic-efs-${local.role_digest}-${each.key}"
```

Their names follow `anthropic-efs-<role_digest>-<role>`, and their policies are `anthropic-efs-transcripts-<bucket_name>` and `anthropic-efs-review-<bucket_name>`. They depend on the bucket policy and on the five roles for retained data. The catalog should carry a warning: a destroy of those five removes these two as well. The published copy is for review only, and the company runs only the file from the **Connect storage** dialog box.